"Standalone" is one of four handoff paths in the `demand-received` skill, which triages inbound demand letters in the litigation-legal plugin of Anthropic's claude-for-legal repository. When a demand is treated as standalone, the skill leaves it in the plugin's inbound folder and makes no change to the portfolio of matters. The folder is:

```
~/.claude/plugins/config/claude-for-legal/litigation-legal/inbound/
```